Anthropic, announcing the Claude for Nonprofits plugin on October 26, 2026, said that cost is only one barrier to nonprofits adopting AI. By Anthropic's account, nonprofits told it that two others stood in the way. One was a lack of people with the skills to put AI to work. The other was a lack of tools built specifically for how nonprofits operate.